An investor reading a shortened trial forecast notices that one assumption gets several paragraphs' worth of bullets while another gets a single line. She wonders how the space was divided.

The condense_part prompt of the Clinical Trial Forecast skill (Anthropic's repository anthropics/life-sciences) tells Claude to allocate words by load. The prompt supplies a ranking of where the forecast's uncertainty sits:

```
Where the forecast's uncertainty sits (allocate the words by load):
{{load_bearing}}
```

The `{{load_bearing}}` placeholder carries that ranking. The load-bearing steps are the ones whose parameters top it. The later cutting rules depend on this idea: tables and figures that ground a load-bearing step are kept untouched in substance, and if a part remains over its word ceiling, the remaining subsections are shortened in proportion to their load. Space is meant to follow the uncertainty in the estimate.